**Decision guide: allow, review, or block unsandboxed retries in Claude Code**

When the Claude Code sandbox blocks a command, Claude can rerun it outside the sandbox by passing the `dangerouslyDisableSandbox` parameter. The Boolean `sandbox.allowUnsandboxedCommands` permits this, and it is `true` unless someone changes it. Choose the option that matches the control you want.

**Retries are acceptable.** Leave the default in place. Your permission mode and permission rules determine whether a prompt appears before a retry.

**Retries are acceptable, but you want to be asked.** To get a prompt on Bash retries in auto mode and `bypassPermissions` mode, add an ask rule, a permission rule that makes Claude Code prompt you, for `Bash(dangerouslyDisableSandbox:true)`.

**You want retries off from inside Claude Code.** Run `/sandbox` and pick **Strict sandbox mode** from the **Overrides** tab.

**A project sets `true` and you want `false`.** The key works in user, project, local, and managed settings. A `false` in `~/.claude/settings.json` wins over the project's `true` on Claude Code v2.1.285 or later. A `false` supplied with `--settings` or in managed settings overrides the project as well.

**The whole organization should be strict.** An administrator deploys this in `managed-settings.json`:

```json
{
  "sandbox": {
    "enabled": true,
    "allowUnsandboxedCommands": false
  }
}
```

Teams that build iOS apps should weigh one side effect: with this pair of values in managed settings, Claude's iOS Simulator tools can be off on Claude Desktop v5.1231.0 or later.